**Decision guide: does the EFS whole-application path fit, and which branch do you take?**

Enterprise Frontier Safeguards (EFS) lets some developers cover their entire application with one user profile. Work through these questions in order.

*Which platform are you on?* The whole-application path is meant for Claude Platform. On any cloud platform, Claude Platform on AWS included, hold off on creating user profiles until you have asked your account team.

*How do you answer the question about your end users, and who holds the key and bucket?* A No answer, together with holding the key and bucket yourself, means one profile is enough for the whole application. In that case there is no eligibility check to run and no eligibility mark to deal with.

*Is a profile already approved for your whole application?* If so, that is the one to use. Setup may create an additional profile, but the approved one stays in service.

*With no approved profile yet, did the Claude Console ask about your end users?* It might do so as you create a workspace with EFS on or switch EFS on for the workspace. The two outcomes lead to different steps:

| What happened | Next step |
|---|---|
| The Console asked | Answering **No** with EFS selected creates or selects the profile. Copy its ID and wait for approval. |
| The Console didn't ask, or EFS was turned on with the Admin API | Create an `application` user profile and request EFS approval for it. |